An IT administrator supports two sister companies, each with its own issue-tracker workspace. The first connected to his AI ticket bot without trouble, and the second was turned away. He wants both to use it.

The refusal is the default behavior of the bridge in the Linear × Claude Managed Agents quickstart (anthropics/claude-quickstarts). The first Linear workspace to install owns the bridge, and installs from others are refused and revoked, because `/oauth/authorize` has no login and every mention from an installed workspace runs a session on the operator's Anthropic credentials.

To serve more than one workspace, he sets `LINEAR_ALLOWED_ORG_IDS` in `.env`. The server logs the organization ID on install, so the log is a place to find such an ID. The same setting serves someone with a single workspace who wants to pin which one owns the bridge.